During a Kubernetes upgrade of self-hosted Claude Managed Agents, the dispatcher that manages sandboxes is stopped and has to be brought back, but not until the server chart has upgraded successfully. How you do it depends on the cluster. GKE 1.36.3-gke.1767000 or later, with sandboxes on the `v1alpha1` API, has its own version-specific steps. Every other cluster upgrades the sandbox chart once per environment, swapping in the right release name (`cma` here), namespace, and sandbox values file:

```bash
helm upgrade cma kubernetes/chart --namespace cma -f cma-values.yaml --wait
```